**Varying requests without losing cached tools and system**

An application with large tool definitions and a long system prompt wants to keep both cached on the Claude API while other parts of its requests vary. Prompt caching allows this for changes that belong to the lowest of its three tiers, the messages cache, because invalidation never climbs to the tiers above. Edits to message content fall in this group, as do changes to images. The third member is `tool_choice`, which can differ per request with the tools and system caches intact.